"repository_dispatch is not permitted for this session type." is an example of a `403` in Claude Tag that names a GitHub Actions operation. This kind of error differs from a repository access failure and says nothing about whether Claude can access the repository. It concerns what Claude can do with GitHub Actions, so it shouldn't be read as a sign of a missing repository grant.